Subtotal: For Brands lets users ask Claude about five kinds of things in a brand's Subtotal data: purchases, items, brands, retailers and connections. Its Claude marketplace listing gives example topics, namely top products, spend by retailer, monthly trends, average order value and repeat buyers. The questions draw on verified retail purchases that the brand's customers have chosen to share through Subtotal.